**When Claude replays an old incident in oncall-kit validation, it reads the whole thread including the resolution, right?**

No. For each held-out incident in Phase 3 (Validate), the `oncall-setup` skill in Anthropic's oncall-kit has Claude take only the triggering alert or first message. From that starting point it runs the kit's `triage` skill as if the incident were live, in read-only mode, and produces the diagnosis it would have posted. Long-running holdouts require one more output, the >30-minute update. That update is graded against the story-so-far spec in step 6a of the `triage` skill, so for those incidents the grade covers more than the diagnosis.